The board meets soon, and a startup founder has slides to prepare. He is not an accountant, and he would like to ask about the company's numbers in ordinary sentences and then turn the answers into a presentation.

His company runs on the Campfire ERP (enterprise resource planning system), so the Campfire integration in the Claude marketplace applies to his case. According to its listing, users can ask questions about projects, contacts, and financials in natural language. The same listing says they can create board decks, generate insights from their data, and make informed decisions "as a native part of your AI workflow."

For the founder, two of those claims matter most: plain-language questions cover the research, and board deck creation covers the slides. He starts from claude.com/marketplace/plugins/campfire and chooses "Add to Claude".